**Q: Can a self-hosted Managed Agents session use a memory store at all? We reach Claude through Claude Platform on AWS, if that matters.**

It does matter. On Claude Platform on AWS, sessions that run on self-hosted environments can't attach memory stores. Claude Models on Google Cloud (Anthropic managed) has the same restriction.

Outside those two exceptions, Claude Managed Agents (beta) attaches a memory store, the persistent document collection an agent carries between sessions, identically for cloud and self-hosted environments: you put a `memory_store` entry in the session's `resources` array at creation. One more limit applies to self-hosted environments. They accept only `memory_store` resources, so other resource types, such as files, can't be listed in `resources` for those sessions.